Claude can perform a Claude Haiku 5.5 migration itself, or only survey the breakage. A developer who wants a list of problems with no edits made sends a prompt that tells Claude to leave code alone:

```text
/claude-api list what breaks moving to claude-haiku-5-5. Don’t edit code.
```

One who wants the existing project converted sends the migration prompt:

```text
/claude-api migrate this project to claude-haiku-5-5
```

Each prompt begins with `/claude-api`.